Stepping down a version number was the plan when an amateur astronomy club's newsletter script stopped working: the webmaster swapped `claude-1.3` for `claude-1.2`, then for `claude-1.1`, and the Claude API refused each request.

Trying `claude-1.0` would end the same way. Anthropic told developers on September 4, 2024, that the Claude 1 models would retire, and all four versions, `claude-1.0`, `claude-1.1`, `claude-1.2` and `claude-1.3`, were retired on November 6, 2024. A retired model is no longer available, and the Messages API answers such requests with a 404 `not_found_error`. The recommended replacement is the same for all four: `claude-haiku-4-5-20251001`. The webmaster puts that ID in the script and tests it on a past month's stargazing notes. These dates cover Anthropic-operated platforms, including the Claude API; partner-operated platforms such as Amazon Bedrock keep their own schedules.